A game studio has its own build machines with the engine and toolchain already set up. The team wants an agent to compile levels and run scripts on that hardware, and would prefer not to recreate the setup in someone else's containers.

Claude Managed Agents (beta) supports this with a self-hosted sandbox. Every session needs an environment, the reusable template that describes where its container comes from. An environment with `type: "cloud"` uses Anthropic's infrastructure, and one with `type: "self_hosted"` moves tool execution to infrastructure that the studio runs. In TypeScript:

```ts
const env = await client.beta.environments.create({
  name: "studio_builds",
  config: { type: "self_hosted" },
});
```

With that `config`, `bash`, file operations and code execute in a container the studio controls, reached through an outbound-polling worker. The agent loop itself remains with Anthropic.